**I turned notifications off in Claude Code, yet my `Notification` hooks still fire when a mod calls `$.ui.notify`. Is that a bug?**

That's the intended behavior. When a mod's `$.ui.notify` call reaches a running session, your `Notification` hooks run with the type `plugin_notification`. They run even when the call's answer is `disabled`, meaning that `preferredNotifChannel` is `notifications_disabled`. They also run in a session with no terminal, where the answer is `no-surface`.

There are two exceptions. No hook runs for a call made before the session starts or while Claude Code is exiting. And the hook that the mod called `$.ui.notify` from is left out of that run, so a `classic.Notification` hook that notifies isn't called again for its own notification.